**How to write, read and remove Claude Code managed settings for one RBAC group (TypeScript, beta)**

This procedure uses the beta resource `client.beta.organization.claudeCode.managedSettings.rbacGroups` in the Anthropic TypeScript SDK. An RBAC (role-based access control) group is addressed by its ID, written `rbacGroupID` here, and `params` stands for the request parameters of each call.

1. **Survey the per-group settings.** Call `list({ ...params })`. It performs GET /v1/organizations/claude_code/managed_settings/rbac_groups and returns `BetaClaudeCodeRBACGroupManagedSettingsSummariesPageCursor`, a page of summaries paginated by cursor.
2. **Write the group's settings.** Call `set(rbacGroupID, { ...params })`, which performs POST /v1/organizations/claude_code/managed_settings/rbac_groups/{rbac_group_id} and returns `BetaClaudeCodeRBACGroupManagedSettings`. This resource has neither a `create` nor an `update` method, so `set` is the write operation.
3. **Read them back.** Call `retrieve(rbacGroupID, { ...params })`, a GET on the same per-group path. The return type matches that of `set`: `BetaClaudeCodeRBACGroupManagedSettings`.
4. **Remove them when they are no longer wanted.** Call `delete(rbacGroupID, { ...params })`, a DELETE on that path. Its return type is different from the others: `BetaDeletedClaudeCodeRBACGroupManagedSettings`.

```ts
const rbacGroups = client.beta.organization.claudeCode.managedSettings.rbacGroups;

const page = await rbacGroups.list({ ...params });
const written = await rbacGroups.set(rbacGroupID, { ...params });
const current = await rbacGroups.retrieve(rbacGroupID, { ...params });
const removed = await rbacGroups.delete(rbacGroupID, { ...params });
```

Of the four methods, `list` alone takes no group ID. The other three share one URL and differ by HTTP verb: POST for `set`, GET for `retrieve` and DELETE for `delete`.